Seeing each request and response in the logs of an anthropics/commerce-agents demo requires raising the log level, since the default `INFO` writes just one line per model call. The setting for that is `DEMO_LOG_LEVEL`:

```bash
DEMO_LOG_LEVEL=DEBUG
```

A separate variable handles the case where the demo API must answer to Host values beyond `localhost` and `127.0.0.1`. Those extra values go in a comma-separated list in `DEMO_ALLOWED_HOSTS`, which has no value by default.